The operations lead at a property management firm has staff who fill out a long web form dozens of times a day. The job involves scrolling down, clicking fields, typing, pressing keyboard shortcuts and checking the screen. She asks her developer whether Claude could request all of those steps or only simple clicks.

Claude's computer use fits this task. It is a form of tool use in which Claude asks the developer's infrastructure to interact with a computer interface. Once the developer enables it by sending the special computer tool schema, Claude can request:

- Mouse movements and clicks
- Keyboard input and key combinations
- Screenshots
- Scrolling and other interface interactions

Each of these arrives at the developer's server as a tool use request. The server performs the action in a computing environment and sends the result back to Claude.